An average of 2.3 out of 10 and a pass rate of 0.0 percent across 50 test cases may look disappointing. Those were the results for the intentionally basic first prompt in the athlete meal-planning example of Claude Academy's course Claude with Google Cloud's Vertex AI. The course regards such a score as a perfect place to start, because so much room remains to show improvement. This first measurement of a prompt is its baseline performance.